Buttons A and B on the claude-desktop-buddy device, Anthropic's desk pet for the Claude desktop apps, change function with the screen. A, on the front, goes to the next screen from the Normal, Pet and Info screens, and approves during an approval prompt. B, on the right, scrolls the transcript on the Normal screen, goes to the next page on Pet and Info, and denies during an approval prompt. Holding A opens the menu from any of the four.